Connectors from your Claude account are available in a Claude Desktop SSH session, the kind of session that runs Claude Code on a remote machine such as a dev box or a cloud VM. Their availability has one condition: they work while Desktop is connected to the remote machine. This ties connectors to the live connection, whereas the task itself can keep running remotely after you close your laptop.